Keeping an environment on record while freezing it for good is a different request from removing it. In Claude Managed Agents (beta), where an environment is a reusable template for containers, the frozen, read-only state is terminal and has no way back. That state comes from the archive call, `POST /v1/environments/{id}/archive`. Removal has its own call, which answers with a 204: `DELETE /v1/environments/{id}`. A client should treat the two as separate actions with separate methods and paths.